**My Verification Portal card for Enterprise Frontier Safeguards says View, but I never submitted anything. What does that label mean?**

**View** means your company already applied for Enterprise Frontier Safeguards (EFS, in beta), even if you didn't do it personally. Open the application's page. If it shows **Finish setup**, click that to reach the terms. If it doesn't, wait for the decision.

Had the card shown **Apply**, you would need to apply for EFS yourself. When you can't open the portal at all, or none of these cases explains why your Claude Platform on AWS organization has no access, ask your Anthropic account team or contact Anthropic support.